Unit tests for a ski resort's staff portal assert that any control with a sign-off attached must be passing, and a real payload just broke them. It came from the Security posture endpoint of Claude Platform's Compliance API, abridged here:

```json
{
  "id": "oauth_conditional_access",
  "status": "not_attested",
  "rating": "not_attested",
  "attestation": {"state": "review_due", "attested_at": "2026-11-02T09:30:00.008771Z"}
}
```

The payload is valid. While an attestation is not in effect, the control's `status` and `rating` are as if there were no attestation, which for this manual control means `not_attested`. An attestation of a kind that the response normally shows still appears, with a `state` other than `in_force` or `null`. A kind that the response leaves out, such as Failed (`control_failed`), stays `null` after it lapses. The tests should take the result from `rating` and use `state` to tell whether a displayed attestation still counts.